**We're taking our Instagram account into a couple of new regions, and one of the languages reads right to left. Does the Automations.app Instagram plugin for Claude have anything for that?**

It does. The Instagram Posts Skills - Automations.app plugin includes a skill named `instagram-brand-voice-localization`. According to the plugin's listing, this skill adapts the text and graphics of static Instagram posts to five things: a documented brand voice, the audience's language, regional context, reading direction and cultural nuances. Reading direction is the item that matches your right-to-left case. The listing describes the brand voice as a documented one, and the scope it gives is static posts, with graphics included alongside the wording.